**I've got a spreadsheet of survey results and no idea what's in it yet. Can Claude help me poke around before I settle on a story?**

Yes, the Claude app suits that stage well. Upload the data as a CSV and ask for a correlation matrix, which is a grid showing how strongly each variable moves with every other one. Claude builds it inline in the conversation, covers every pair of variables, and makes the cells clickable. Below the grid, it can flag the patterns that deserve a second look. Treat those flags as a place to begin. You click into whatever interests you and keep working through the data with Claude before committing to a reading.